To have exactly one Idira Secure Workload Access (SWA) workload act as a Claude service account, pair its complete SPIFFE ID and the Anthropic audience with that account's `svac_...` ID:

```json
"match": {
  "subject_prefix": "<full SPIFFE ID>",
  "audience": "https://api.anthropic.com"
},
"target": { "type": "service_account", "service_account_id": "svac_..." }
```

These two blocks belong to a federation rule in Claude Workload Identity Federation. A sample rule adds a `name`, an `issuer_id` (`fdis_...`), a `workspace_id` (`wrkspc_...`), `oauth_scope` set to `workspace:developer`, and `token_lifetime_seconds` set to 600.